**`estimate.py probe` in the support-desk as-tool run**

`estimate.py` produced the advance estimate for the baseline of the as-tool example run (2026-10-09) in the single-agent-loop-kit's support-desk example. It worked from a variant named `probe`, a small trial in which tasks t08 and t09 ran once each:

```
estimate.py probe --tasks 17 --reps 2 --heavy 2
```

The estimate covered 34 conversations. The heavy count of 2 stood for t09 and t12, the two tasks that give a serial number. The plan warned that the estimate "Rests on two measured tasks."